Two teams at a training company are planning Windows features around shared screens. The first only has to display an instructor's slides in a panel. The second has to record what the instructor shows. Their technical lead wants to know whether both should be built the same way.

The Zoom plugin for Claude describes two approaches in its Windows guide to the Zoom Video SDK, and the choice depends on who handles the frames. The guide recommends the Canvas API, which lets the SDK render the shared screen directly to the app's window handle (HWND). That fits the first team, which passes its window to `subscribeWithView`.

The guide labels the Raw Data Pipe as advanced. It is meant for cases where the app must process the shared screen frames itself, as in recording, effects or computer vision. The recording team's feature belongs in that category.